Kofi tests his school-handbook assistant by running the same set of questions over and over. He doesn't want each rerun to call the embedding service for questions it has already processed.

The `search` method of the Python class `SummaryIndexedVectorDB`, in the Claude Cookbook retrieval augmented generation (RAG) guide published July 2, 2024, caches query embeddings in a dict named `query_cache`, keyed by the query text:

```python
if query in self.query_cache:
    query_embedding = self.query_cache[query]
else:
    query_embedding = self.client.embed([query], model="voyage-2").embeddings[0]
    self.query_cache[query] = query_embedding
```

A repeated question skips the Voyage AI call. A new one is embedded with `voyage-2`, the same model used for the documents. Because the key is the text itself, a reworded question counts as new. Each search calls `self.save_db()` before returning its results, which writes the cache to disk for later sessions.